# OpenShell 0.0.116 and 0.1.2 compared: two findings

Most entries in the ISSUES.md of the openshell-policy project, part of Anthropic's claude-quickstarts repository, were seen on NVIDIA OpenShell 0.1.2. Two findings reach back to 0.0.116, and their status on the newer version differs.

| Finding | 0.0.116 | 0.1.2 | Project's status |
|---|---|---|---|
| Binary rules extend to child processes | Held | Holds | Not an issue |
| Sandbox JWT expires with `gateway_jwt.ttl_secs` set | Seen | Not yet re-checked | `ttl_secs` left unset |

**Child processes.** A network rule in OpenShell lists `binaries` allowed to use its endpoints. A process missing from that list still gets access when one of its ancestors is on it, so a rule naming a shell or an interpreter also covers whatever that program launches. For a time the ISSUES.md said this had been resolved in 0.1.2. That claim came from a faulty test: given a lone command, as in `bash -c 'curl …'`, bash execs it instead of forking, and the resulting curl has no bash ancestor to inherit from. The file now states that the behavior holds on both versions.

**Token expiry.** Each sandbox's supervisor keeps a channel to the gateway. On 0.0.116, when `gateway_jwt.ttl_secs` was set, a sandbox that outlived the TTL lost that channel with `ExpiredSignature`, since the token was never renewed. The sandbox then flushed no logs or denials, got no policy refresh, and failed on `sandbox exec`. The project has no result for 0.1.2 yet. It names long-lived sandboxes as the shape that would hit the problem, and avoids it by not setting `ttl_secs`.